**Withheld instructions: the three triggers**

Withheld instructions are values that the Claude Compliance API user preferences endpoint (beta, Claude Enterprise only) does not return. It withholds both `conversation_preferences` and `cowork_global_instructions` for a member who chose to start fresh in a domain claim, missed the deadline to respond to one, or started moving personal account data into an organization before September 1, 2026 (UTC). A domain claim asks people to move that data into an organization or start fresh without it. A move counts with or without a claim, even if unfinished. Any organization can be involved, including one outside your parent organization.